**How do I express "no domain limit" for one web tool in Claude Managed Agents?**

Leave the list out of that tool's config entry, or send `null` for it. In this Python toolset, `web_fetch` has no per-tool domain list, while `web_search` has one:

```python
{
    "type": "agent_toolset_20260401",
    "configs": [
        {"name": "web_search", "allowed_domains": ["arxiv.org"]},
        {"name": "web_fetch", "max_content_tokens": 50_000},
    ],
}
```

An empty list does not mean "unrestricted." The API refuses it with a 400 `invalid_request_error` whose message includes `allowed_domains: Empty list of domains is ambiguous. Provide at least one domain or null.` The ban on empty lists covers `blocked_domains` as well.

Dropping the per-tool list doesn't remove other limits. Your organization's settings on the Claude Console's Capabilities page still apply, and so does the `allowed_hosts` list of a cloud environment with `limited` networking.